**Linked evidence and prior growth areas in a Cowork review prompt**

Two phrases in a Claude Cowork performance review prompt do specific work. Asking for "evidence linked for every claim" makes the draft defensible in calibration, because no statement rests on impressions alone. Asking Cowork to draw on "their last review's growth areas" brings in prior context, so the review tracks the engineer's progress instead of capturing a snapshot of one quarter.